Returning from leave, a mobile developer reopens a months-old conversation in the Code tab of Claude Desktop and reads that the model isn't available. His company connects the app through Foundry, and the app updated while he was away.

The fix for an older Code conversation with this message is one command:

```
/model default
```

The update did change models. In third-party (3P) deployments, Claude Desktop v18.19841.1 (2026-12-01) changed the name `opus` to mean Opus 5.5 instead of Opus 4.6 with Foundry, unless an entry in the `inferenceModels` setting has `anthropicFamilyTier` set to `opus`. New Foundry sessions with no `inferenceModels` started on Sonnet 5.5. If his administrator wants `opus` tied to a particular model, an `inferenceModels` entry with that tier is the way to do it.